**`agent.thinking`, `agent.message` and `agent.thread_context_compacted` in brief**

`agent.thinking` tells a Claude Managed Agents client only that the agent is thinking. It is a progress signal, and the thinking content is not included in it. `agent.message` is the event that holds the agent's text output, so it is the one to render or store. `agent.thread_context_compacted` holds a different kind of news: it reports that the conversation context was compacted.